**Benevity is connected in Claude and I found a charity I like. So now I can just tell Claude to send them $50, right?**

No, donating through Claude isn't possible with the Benevity connector. The connector supports research only: it lets Claude search Benevity's database of verified nonprofits and show you profiles with mission statements, program descriptions, and geographic focus. To give money, visit the nonprofit's website directly. The connector does supply direct website links to organizations, so you can do the research in Claude and then go to the charity's site to make the donation. The connector is available on the paid Claude plans, namely Pro, Max, Ultra, Team, and Enterprise.